A financial planner spent an hour on an introductory call in which a prospective client described retirement hopes, family plans and an old workplace account. The firm's note-taking software captured the call, and she would be embarrassed to ask the same questions again.

The prospect-intake skill in Anthropic's Claude for Financial Advisors plugin handles this when a meeting-intelligence tool, for example Zocks, is connected. Claude is told to check that tool for a prior conversation with the prospect and pull the facts it already captured: goals, life details and account mentions. Those facts are reused, so neither the advisor nor the prospect is asked for them again. Claude cites them as coming from that conversation and does not treat them as missing in Step 2, where the prospect's files are cleaned.